**The `"not_available"` plugin level**

`"not_available"` is a level for an individual plugin in a Claude Desktop on 3P marketplace entry whose `installationPreference` is `"by_plugin"`, which requires version 20.3155.0 or later. Claude Desktop hides a plugin at this level. For users who already have the plugin, the app stops loading it. Earlier versions ignore a `"by_plugin"` entry entirely, so devices on them keep the plugin.

```json
"installationPreference": "by_plugin",
"plugins": { "old-reports": "not_available" }
```